**A key that belongs to no Workspace**

Rafael's automation at a travel startup switches off stale API keys and files each result under its Workspace. One response breaks the routine because it has no Workspace ID to file under.

The response from the Claude API's beta Disable API Key endpoint (`POST /v1/organizations/api_keys/{api_key_id}/disable`) is a `BetaAPIKey` object, and its `scope` field says where the key belongs. For this key it reads:

```json
"scope": {"type": "organization"}
```

An organization scope means that the API key has no Workspace. Only two kinds of key can have it: an Admin API key, or a principal-bound API key, meaning one that acts as a User or a Service Account. Rafael changes his routine to read `scope.type` first. It looks for `workspace_id` only when the type is `"workspace"`, and files `"organization"` keys under a separate organization-level heading.